To repeat her test of Claude, Yuki, a lab technician, scrolled to the bottom of the same conversation and typed "do it again". The first set of answers was still sitting right above her request.

The Claude Academy course AI Fluency for Scientists (beta) gives a cleaner procedure for running a personal benchmark, a repeatable set of your own tasks, twice:

1. Start a new chat, so that nothing said earlier affects the result. If memory is on, turn it off for this chat only before sending the first message. Run the benchmark.
2. Start a second new chat, so that Claude can't reread its first answers. Again, if memory is on, turn it off for this chat only before the first message.
3. Send the same prompt as in the first chat.

The Help Center shows how to turn memory off for one chat.